# Worked example: one `doc_id` value, from menu to prompt

The Claude Academy course on Claude with Google Cloud's Vertex AI builds an MCP (Model Context Protocol) server and a Python client with a command-line interface (CLI). Tracing a single value through that project shows how MCP prompt arguments work.

**The server's definition.** In `mcp_server.py`, the `@mcp.prompt` decorator names a prompt "format". Its job is to rewrite a document in Markdown, and the function behind it is `format_document`. The prompt expects a parameter called `doc_id`. Every parameter of a prompt function on an MCP server becomes an interpolation variable, a slot that a client can fill with a value, so `doc_id` is such a variable.

**The user's choice.** At the CLI, the user types a forward slash and the available prompts appear as commands. The user selects "format". Since the prompt has a required argument, the CLI asks for a value, and the user chooses which document to format.

**The client's request.** The chosen value goes into the arguments dictionary, typed `dict[str, str]`, under the parameter's name. With `client` as the MCP client object and `chosen_doc` as the string for the selected document:

```python
messages = await client.get_prompt("format", {"doc_id": chosen_doc})
```

The prompt is requested by the name "format", while `format_document` is the name of the function that implements it on the server.

**The finished prompt.** The server places the `doc_id` value between `document_id` tags in the prompt text, and the client receives the completed messages.